When a Claude Code plugin won't install because its dependency was refused, the fix is to install that dependency alone first, from its own view in `/plugin`, where Claude Code points the user. The refusal happens when the dependency's marketplace entry sets a command for its download headers, the `headersHelper` field. Such a plugin is also turned away when it comes from a plugin suggestion or is part of a multi-plugin install, though in a bulk install the remaining plugins are installed as usual.